**Reference card: Claude models whose batch prices come with conditions**

Seven Claude models have an availability note attached to their Message Batches API price. The Message Batches API handles Messages requests asynchronously. Prices below are per MTok, meaning per million tokens.

| Model | Batch input | Batch output | Condition |
| --- | --- | --- | --- |
| Claude Mythos 5.2 | $4 | $20 | Limited availability |
| Claude Mythos 5.1 | $5 | $25 | Limited availability |
| Claude Mythos 5 | $5 | $25 | Limited availability |
| Claude Opus 4.1 | $7.50 | $37.50 | Retired, except on Claude Models on Google Cloud (Google managed) and Bedrock |
| Claude Opus 4 | $7.50 | $37.50 | Retired, except on Claude Models on Google Cloud (Google managed) |
| Claude Sonnet 4.5 | $1.50 | $7.50 | Retired, except on Amazon Bedrock (bedrock-runtime) |
| Claude Sonnet 4 | $1.50 | $7.50 | Retired, except on Claude Models on Google Cloud (Google managed) |

**Limited availability.** Each Mythos model costs the same in a batch as the Claude Fable model with the same version number. Use is restricted to organizations verified through an Anthropic verification program, such as the Cyber Verification Program. An organization gets considered by applying to whichever program covers its use case.

**Retired.** The four retired models may still be available on other cloud platforms, and the exceptions differ from one model to the next.

**Models without either label.** Claude Sonnet 4.6 has the same $1.50 input and $7.50 output rate as the two retired Sonnet models. Claude Opus 4.5, 4.6, 4.7, 4.8 and Opus 5 are all priced at $2.50 input and $12.50 output, one third of the rate listed for Opus 4.1 and Opus 4.